A missing or negative `ttlMs` has a defined meaning for clients of the Model Context Protocol (MCP), specification version 2026-07-28. `ttlMs` is the server's freshness hint in milliseconds. When it is absent, which should only happen with older server versions, clients SHOULD assume `0`, meaning immediately stale, and rely on their own caching heuristics or on notifications. When it is negative, clients SHOULD ignore the value and treat it as `0` too.